**Q: Nearly every note I see has a social-history line about smoking or drinking and a list of long-term meds. Does the Claude for Healthcare ICD-10-CM skill put codes for those on the claim?**

Usually not. Anthropic's icd10-cm-skill leaves status, lifestyle and counseling codes off an outpatient claim. It names nicotine dependence (F17.x), alcohol use (F10.x), long-term medication (Z79.x), device or stent status (Z95.x) and counseling (Z71.x).

The exception is when the item is a substantial focus of the visit. A passing mention or a routine social-history line doesn't meet that bar, so a note that merely records smoking in the social history would not bring F17.x onto the claim.